Tomasz maintains a set of older NetSuite customizations for a furniture distributor. This quarter his list includes updating aging scripts, reviewing who is allowed to do what, and writing documentation that nobody wrote the first time. He wants to know whether one Claude add-on reaches all of those areas or only script writing.

The NetSuite SuiteCloud plugin on the Claude marketplace covers more than scripts. It includes skills that support key areas of SuiteCloud development, and its listing names these examples: SuiteScript, SDF, UIF SPAs, security, permissions, documentation, modernization, and SAFE Guide best practices. Tomasz's three jobs line up with items on that list. Updating old scripts falls under SuiteScript and modernization, the access review falls under permissions and security, and the write-up falls under documentation. The listing introduces these areas with "such as," so they are given as examples of what the skills support.